On AWS, a wrong role trust policy or a misconfigured IAM OIDC provider can stop the Claude for Office add-in from connecting, and the `Raw error:` block of its error paste then reads `STS AssumeRoleWithWebIdentity failed`. Behind an LLM gateway, a bad token or a key the gateway rejects surfaces as `HTTP 401/403`. These mappings from cause to message are listed in the claude-for-msft-365-install plugin's `debug` command, found in the anthropics/financial-services repository.